**Q: Once Claude is hooked up to my Android apps, how much of my data does it pull?**

Only what each specific request needs. Claude for Android accesses:

- **Location:** your current location, only when it's relevant to the request (the location tool is currently unavailable to Team and Enterprise members)
- **Calendar:** event details, to check availability and create or modify events
- **Health:** data from Health Connect, Android's health data platform, only when your question requires it and you've granted permission (in beta on Pro, Max and Ultra, US only, Android 14 or later)

Alarms and timers are created directly with your device's standard alarm and timer functions, without accessing personal data. Claude doesn't read existing messages or emails.